A demand generation manager at an industrial equipment supplier keeps every prospect in HubSpot, complete with scores and stages. He wants his nurture emails to reflect that information instead of treating all contacts alike.

When a marketing automation tool or CRM (customer relationship management system) such as HubSpot or Marketo is connected, the email-sequence skill in Anthropic's Marketing plugin gives Claude specific directions. Claude is to reference lead scoring data to inform segmentation and exit conditions, which are the rules that remove a recipient from the sequence after converting. It is to use lifecycle stage data to tailor messaging for each segment. It is also to note how to set enrollment triggers, the conditions that add someone to the sequence, based on CRM properties or list membership.

The manager runs `/email-sequence` with HubSpot connected so that these directions apply to his sequence.